An engineering manager named Tomás notices that his team's work gets sloppier whenever a release date looms, and that quality depends heavily on who wrote the change. He wants to know whether handing tasks to AI agents would improve that.

Anthropic's article on the key benefits of transitioning to agentic coding, meaning AI agents that carry out whole development tasks autonomously, makes specific claims here. It says teams that implement agentic coding will see fewer production incidents, reduced technical debt accumulation, faster debugging when issues occur, and more maintainable codebases. The reasoning it offers is that agents act as "quality gatekeepers": they ensure standards are met consistently regardless of deadline pressure or an individual developer's experience level. Those are the two sources of variation Tomás observed. These outcomes are Anthropic's claims in that article, so Tomás can treat them as things to check against his own team's results.